Months ago, Mei turned off the trust setting in Claude Desktop's in-app configuration window, exported a profile, and deployed it to her hospital's research laptops through device management. She expected each user to be asked before settings from the bootstrap server (the HTTPS endpoint that returns each user's configuration) applied. Nobody ever saw a prompt.

Her export came from an older version. Before Claude Desktop 20.10192.0, a profile exported from that window left out `trustBootstrapDelivery` when the setting was turned off. With the key absent, the default holds, and a `bootstrapUrl` set by machine-scoped device management is trusted without prompting.

To have the app ask each user on devices where device management sets `bootstrapUrl`, Mei opens the configuration window in Claude Desktop 20.10192.0 or later. She selects **Ask each user** in the **Trust bootstrap-delivered settings** menu, exports the profile again, and deploys the new one.